Someone scanning dashboards for a particular Claude Managed Agents session is helped by a readable name, and an application may want to store its own labels, such as a ticket number, on the session. The name goes in the `title` string and the labels go in the `metadata` object as key-value pairs. Neither is required when the session is created. TypeScript example:

```ts
const session = await client.beta.sessions.create({
  agent: agent.id,
  environment_id: environmentId,
  title: "Fix login bug",
  metadata: { ticket: "1042" },
});
```